**Porting a loop-level denial from TypeScript to Go**

*Our TypeScript Claude agent blocks risky calls from the tool runner loop like this. What's the Go equivalent?*

```typescript
runner.pushMessages(
  { role: "assistant", content: message.content },
  { role: "user", content: toolResults }
)
```

Go has none. Your code is a take-over: you inspect the tool call in the message that the runner (beta) yields, then send the assistant message and a `tool_result` for every call yourself. In TypeScript it stops the function only if every call gets a `tool_result`, and you should limit the number of turns. Go's `AppendMessages` doesn't take over, so gate in the tool's handler and return a "user declined" result. Python and C# also need the gate inside the function, because there the function still runs after a take-over.